# Adding a language model to a Zoom Team Chat bot

The Zoom plugin, a partner-built Claude plugin in the GitHub repository anthropics/knowledge-work-plugins, helps with planning, building and debugging Zoom integrations. Its team-chat skill includes an example titled "LLM Integration", stored at `partner-built/zoom-plugin/skills/team-chat/examples/llm-integration.md`. The example describes using a large language model (LLM) to work out what a user intends from a Zoom Team Chat message. The application then either calls Zoom APIs or answers with rich message cards.

The skill recommends a flow of five steps:

1. Receive the `bot_notification` event.
2. Extract the user's text and the channel context.
3. Classify the intent with the LLM.
4. Execute safe backend actions.
5. Send a structured response back to Team Chat.

Work in this flow is split between interpretation and action. Intent classification, the third step, means deciding what kind of request a message represents, and this is the step assigned to the LLM. The example names three intents: meeting actions, help and status. Acting on the result comes in the fourth step, where the backend carries out safe actions. Creating meetings and listing meetings are the two illustrations given for that step.

The first two steps gather the input, starting from the incoming event, and the last step returns the result to Team Chat, where the message came from. For implementation, the example points to two references, Chatbot Setup (`chatbot-setup.md`) and Sample Repositories.